A backend engineer at a small company is about to ship a new login feature, and the one security specialist is booked for weeks. He wonders how much checking he could do himself. Anthropic's 2026 Agentic Coding Trends Report predicts that security knowledge will become democratized. With improved agents, it says, any engineer can become a security engineer capable of delivering in-depth security reviews, hardening and monitoring, work that previously required specialized expertise. The prediction has a limit: engineers will still need to consider security and consult with specialists. What the report expects to change is the difficulty, since building hardened and secure applications will become easier. On that view, the engineer could use agents for review and hardening while still consulting the specialist.